A data engineer loading Claude artifact discussion events into a warehouse defined an enum column with only "reply" and "resolve". Half of his nightly inserts now fail on values he never anticipated.

The events are `claude_artifact_commented` activities from the Compliance API endpoint `GET /v1/compliance/activities`, which record comment activity on published artifacts. Their `comment_action` field takes one of 15 values:

```
"activate_thread", "asked_resolve", "create_thread", "deactivate_thread",
"delete_comment", "delete_thread", "edit_comment", "move_thread",
"reopen", "reply", "resolve", "send_to_claude", "session_resolve",
"unsend_to_claude", "unspecified"
```

The recorded actions include a new thread, a reply, a thread resolved, reopened or deleted, a thread's Claude activation granted or revoked, a comment rewritten by its author, an existing comment sent to or withdrawn from Claude, and a thread resolved by a Claude session. His column should allow all 15, including "unspecified".